**Step by step: from a question to a chart with Rystad Energy - Ask Data**

This walkthrough follows one analytical question through Rystad Energy - Ask Data, the Claude marketplace plugin that connects Claude to Rystad Energy's data cubes (proprietary datasets such as UCube and PowerCube). The user in the example has a Rystad subscription and has added the plugin to Claude.

1. **Ask.** The user types a question about an energy market into the Claude conversation, in plain language.
2. **Find a cube.** Ask Data looks across the Rystad cubes that the user subscribes to and identifies which of them can answer the question.
3. **Query.** A cube is queried for that specific question, and the figures are returned to the conversation.
4. **Read the context.** Alongside the numbers, the result states the dimensions, units and filters used, so the user can see what the figures measure and how they were narrowed.
5. **Work with the results.** Ask Data lets Claude explain the results, compare them and chart them, all within the same conversation. The user might ask for an explanation of one figure, then for a chart of the full set.

None of these steps alters the user's Rystad account. The connector is read-only: it runs queries against subscribed data and never changes anything in the account.